An instruction such as "develop a clear, engaging script that transforms complex information into digestible insights using relatable examples and thought-provoking questions" suits educational videos specifically. Other genres, such as Comedy or Reviews, each have a complete script generation prompt of their own, with a "TOPIC" placeholder marking where the subject goes. These per-genre prompts are the prompt templates of a routing workflow, a Claude API pattern that categorizes a video topic and then selects the template for that category.